A `download_completed` entry, like the other download entries in `browser_state.state_changes`, becomes one line of text for Claude in the Claude API's browser use tool (`browser_toolset_20260801`):

```text
Download completed with download_id: dl-1, URL: "https://example.com/pricing/price-list.csv". Saved to "/home/user/downloads/price-list.csv". Size: 48213 bytes.
```

Lines keep the order of the entries. They sit below the result's text after a blank line and above any Tab Context footer (the tab summary). All member results show them, `zoom` and tab-management results included, so your own text can skip the download.